**Q: Why two timestamps in the header of my Claude for Manufacturing dashboard?**

A: They are two different clocks. The header reads "Updated [timestamp] · data as of [timestamp]". "Updated" is the time this run published the page, while "data as of" is the newest source the numbers rest on. The plugin's live-dashboard rules change the first word on a fallback page, the one handed over in the conversation when publishing was unavailable or failed. Because that page was not published, its header says "Generated [timestamp] · data as of [timestamp]" instead.